A connection to api.pagespool.com is provided by a component called "Pagespool for Video Transcription". It is listed together with one other component, video-to-text, which is for getting the words of a recording as text. This pair makes up the included contents of Video to Text, the Claude marketplace plugin made by Pagespool for transcribing video.